**Q: Approved profile ID is on the request, traffic is the customer's, still `human_review_exemption_not_approved`. Next thing to look at?**

Look at the state of two features, `storage` and `human_review_exemption`. A customer's Enterprise Frontier Safeguards (EFS) approval covers features like these, and their state decides how you handle a 400 approval error in a workspace with EFS on.

- **Either feature is still `inactive` after a few minutes.** Follow the fix for an inactive feature. It begins with checking whether you marked the customer while you had only the zero data retention (ZDR) terms.
- **Both features are `active`, but refusals continue a few minutes later.** Ask your Anthropic account team.

Both branches allow a few minutes, so let that time pass before you choose one.